Strict tool use, enabled with `strict: true` on a Claude API tool, is best applied selectively when a request has many tools and hits schema complexity errors. The first step is to reserve it for tools where schema violations cause real problems and to rely on Claude's natural adherence for simpler tools. If many strict tools remain, consider splitting them across separate requests or subagents.